**Sending two results for one Claude tool call in Ruby**

One slow call can receive an early "started" reply and a later reply with the outcome. That pattern is async tools on the Claude Messages API, and in Ruby the early `tool_result` carries `status: "running"`. The request must list the wait tool as well, written `{type: "wait_20261101", name: "wait", max_wait_seconds: 600}`, where 600 is the longest single wait in seconds. The application answers `wait` calls itself. A client that retries 10 times comes from passing `max_retries: 10` to `Anthropic::Client.new`.